Placing a participant, an image or a web view with the Zoom Apps SDK (`@zoom/appssdk`) uses the same five layout options: `x`, `y`, `width`, `height` and `zIndex`. A `participantUUID` goes to `drawParticipant`, `imageData` such as `canvas.toDataURL()` goes to `drawImage`, and a `webviewId` goes to `drawWebView`. For removal, a participant is cleared by `participantUUID` through `clearParticipant`, and an image by `imageId` through `clearImage`. These methods belong to the Layers APIs.

```javascript
await zoomSdk.drawImage({ imageData: canvas.toDataURL(), x: 0, y: 0, width: 1280, height: 720, zIndex: 0 });
await zoomSdk.clearParticipant({ participantUUID: 'uuid' });
await zoomSdk.clearImage({ imageId: 'id' });
```